CLUE, Anthropic's detection and response platform, has internal context as its real differentiator, in Anthropic's description. Its tool connections to company systems give Claude institutional knowledge that external security platforms could not access. When an alert fires, Claude can check Slack to see whether the team discussed planned maintenance. It can also query the data warehouse to understand baseline behavior, and examine code repositories to learn what a service actually does.